**I decoded a Claude Tag token and see `tenant`, `agent_id` and `profile_id`. I assume `tenant` is my identity provider's tenant ID?**

It isn't. In a Claude Tag identity token, `tenant` is your Claude organization ID, not your cloud or identity provider's tenant ID. It matches the `org/` segment of the subject in `sub`, and together with `iss` it's the pair you pin to trust tokens from one organization.

`agent_id` repeats the subject's `agent/` segment. `profile_id` is informational: it holds the ID of the bundle the connection belongs to and starts with `capp_`. With made-up IDs, the three look like this:

```json
"tenant": "org_01Hx7rQkPzT9sN3mVbJw2eYd",
"agent_id": "cagt_01Mz4kVnXr8TqWb2pLsJ7hYe",
"profile_id": "capp_01Qw9tHnKj5Rz3mXb7PvL2cY"
```

They appear alongside `iss`, `sub`, `aud`, `iat`, `nbf`, `exp` and `jti`.